**Is there anything from Anthropic on working out whether Claude Code is paying for itself?**

Yes. The GitHub repository anthropics/claude-code-monitoring-guide holds the Claude Code ROI Measurement Guide, where ROI stands for return on investment. It is a walkthrough with four jobs: setting up telemetry, measuring costs, tracking productivity and calculating ROI for Claude Code usage. Its README describes it as "a comprehensive guide to measuring the return on investment for Claude Code implementation in your development organization." The repository name says "monitoring", while the document inside goes by the ROI title, so both names lead to the same material.